A platform engineer supports two teams that use the same model. One team calls Anthropic directly, and the other reaches the model through a cloud provider. After the first team's requests start failing, the second team asks her whether its cutoff falls on the same day.

It may not. The Claude changelog entry dated Nov 30, 2026 announces that Claude Sonnet 4.5 is retired on the Claude API, where requests to it now return an error. The same entry notes that Amazon Bedrock and Claude Models on Google Cloud (Google managed) set their own schedules, so dates on those platforms can differ.

The engineer therefore cannot carry the Claude API retirement over to the second team's calendar. If that team uses Claude Sonnet 4.5 on Amazon Bedrock or on Claude Models on Google Cloud (Google managed), the schedule that applies is the one that platform sets.